A nonprofit's donation tracker is moving from Ruby 3.2 to 3.3, and the volunteer in charge wants an agent to run the test suite under both and report the differences. She assumed that this required two separate machines. A single cloud sandbox in Claude Managed Agents (beta) is enough. This isolated Linux container, used by `cloud` environments, ships with Ruby 3.1, 3.2 and 3.3, along with Bundler and RubyGems.

The first run needs no preparation, because the `ruby` command runs 3.3, the default. For the second run, the agent sources the `use-ruby-*` script for version 3.2. These scripts are on `PATH`, so no directory has to be hunted down. Sourcing a script switches the current shell, which means that the 3.2 tests must run in that same shell.